After each run, a surveying firm wants every boundary report that its Claude agent wrote copied onto the office server, one folder per job. The agent runs in Claude Managed Agents (beta), and the firm uses the Anthropic Java SDK.

Five steps do it: make a folder named for the session, list the files scoped to that session, page through them, skip what isn't downloadable, and save the rest by file ID.

```java
var outDir = Files.createDirectories(Path.of("session_files", session.id()));
var page = client.beta().files().list(FileListParams.builder()
    .scopeId(session.id())
    .addBeta("managed-agents-2026-04-01")
    .build());
for (var entry : page.autoPager()) {
    if (!entry.downloadable().orElse(false)) continue;
    try (var download = client.files().download(entry.id())) {
        Files.copy(download.body(), outDir.resolve(entry.id()), StandardCopyOption.REPLACE_EXISTING);
    }
}
```

The skip is there because the list also holds files that the firm mounted into the session. Saving by ID avoids `entry.filename()`, which the agent or the uploader chose. Output files can take a few seconds to be listed once the session goes idle.